Environment variables for plugin hooks in a Claude Desktop SSH remote session come from the host, since copied hooks run with the host's environment. A variable that only the device sets, and that Claude Desktop doesn't send, is empty on the host. This is a risk for any hook that deletes or writes under the path held in that variable, because it can then delete or write other files.